**Keeping SDK calls and chat history in one place**

A support application on the Claude API has to send requests and also deal with each message a customer types. Anthropic's Python example assigns the first job to `generate_message` and the second to `process_user_input`, which begins by recording the message in the conversation history:

```python
def process_user_input(self, user_input):
    self.session_state.messages.append({"role": "user", "content": user_input})
```

Requests use an `Anthropic()` client that is constructed after `load_dotenv()` has run. Both methods, the client and the `session_state` reference belong to the `ChatBot` class in `chatbot.py`.